Amara saved a file-change check for her fintech team's Claude Code users and saw no errors anywhere. Days later she learns that edits went through even when the checking program failed. Rereading her JSON, she finds she typed `onfailure`.

In hooks set from the Enterprise Admin Console, which are commands that Claude Code 2.1.336 or later runs on the developer's computer, a misspelled name inside a hook gives no warning. The correct spelling is `onFailure`, as in `"onFailure": "block"`. A misspelled matcher, such as a typo in `"Write|Edit|NotebookEdit"`, is equally silent.

The absence of an error therefore doesn't confirm that the hook works. Amara fixes the name, clicks **Save changes**, and has a developer start Claude Code again and attempt a change that the hook must block. She then confirms that Claude Code really blocks it.